**Why the app contacts Google after a web search**

Reading proxy logs, a support technician notices that analysts' machines contact Google whenever Claude cites a website, and he wonders what is being sent.

The cause is website icons, a non-essential service in Claude Desktop on third-party (3P) 20.10192.0 or later. The app shows an icon for each website that Claude finds in a web search or cites. It asks Google for the icon by the site's main domain, such as `example.com`, and doesn't send the address of the page. A name without a public domain, such as an intranet host, triggers no request.

In a HIPAA-ready organization that uses the Enterprise Admin Console, the app sends none of these requests. Any other organization that handles protected health information stops them by setting `disableNonessentialServices` to `true` in managed configuration. Websites then show generic icons.